**Linked billing, safeguards for customer traffic and service tiers**

Linked billing lets a company's customers pay for the Claude usage in its product through their own Claude organization. Enterprise Frontier Safeguards for customer traffic lets an approved company offer Enterprise Frontier Safeguards, which provides Zero Data Retention (ZDR) on Claude's most capable models, to its own eligible customers. These two are Messages API features. Service tiers, a Claude Platform feature with a different purpose, let a request use the organization's Priority Tier capacity.